**Q: I've been an engineer for years, but I keep misjudging what LLMs will handle well. What on Claude Academy would fix my mental model?**

Look at "AI capabilities and limitations" in Claude Academy's "How AI works" collection. Its purpose is to build an accurate mental model of what large language models (LLMs) can and cannot do. It covers five topics:

- next-token prediction
- knowledge
- working memory
- steerability
- context limits

Its name is close to that of the part of the collection that contains it, "Capabilities and limitations." That part also holds the tutorial "The 4 Properties of AI" and separate resources on hallucination, sycophancy, and bias in AI models.